**What are my options for turning on prompt caching with Claude?**

*Just started on the Messages API. A colleague says to "add cache_control", but examples online put it in different places.*

Both placements are valid, because Claude prompt caching, which reuses an already processed prompt prefix, has two modes. Automatic caching takes a single `cache_control` field at the top level of the request body, and the system puts the breakpoint (the point where the cached prefix ends) on the last cacheable block. Explicit cache breakpoints put `cache_control` directly on individual content blocks that you pick.

All active Claude models support both modes. The one restriction concerns a platform: automatic caching is not available on Amazon Bedrock (`bedrock-runtime`), where a top-level field returns a 400 error and explicit breakpoints are the way to cache.